The team behind a language tutoring app runs its tutor on Claude Managed Agents, Anthropic's beta feature for persisted agent configs and per-run sessions. Their backend makes raw HTTP requests with one hard-coded header, `managed-agents-2026-04-01`. A developer now has to add the first calls to the memory store endpoints and wonders whether the usual header carries over.

It does not. Memory Stores is enabled by a separate beta header, `agent-memory-2026-07-22`, which replaces `managed-agents-2026-04-01` on memory store endpoints. For those requests she swaps the value:

```
anthropic-beta: agent-memory-2026-07-22
```

The swap must be a true replacement, since a memory store request carrying both headers returns a 400. Requests for agents, environments and sessions keep `managed-agents-2026-04-01`. With an Anthropic SDK, `client.beta.memory_stores.*` calls get the memory header automatically.